A developer trying out a new debugging workflow wants to watch, in his terminal, what the agent says and which tools it runs, and to get his prompt back when it finishes.

Claude Managed Agents reports each session's progress as a stream of events. The canonical loop in the Anthropic Python SDK matches on `ev.type`, inside the `with client.beta.sessions.events.stream(session.id) as stream:` block and after the task has been sent there:

```python
for ev in stream:
    match ev.type:
        case "agent.message":
            for b in ev.content:
                if b.type == "text":
                    print(b.text, end="")
        case "agent.tool_use":
            print(f"\n[{ev.name}]")
        case "session.status_idle" if ev.stop_reason and ev.stop_reason.type == "end_turn":
            break
        case "session.status_terminated":
            break
```

`agent.message` carries the agent's text blocks, and `agent.tool_use` carries the tool's name. The loop exits when the session goes idle with `end_turn` or when it terminates. The Claude Cookbook packages this loop as `stream_until_end_turn(client, session.id)` in its `utilities.py`.